A new hire at Mei's startup connected to a fresh server seconds after opening Claude Desktop on Windows, and the app used its own SSH client. Mei knows that hosts can stick to that client and worries that this one is now stuck.

With `sshTransport` unset or `auto`, a host reached only with the built-in client does stay on it, unless the cause was temporary. Three causes are temporary and don't keep a new host of an SSH remote session on the built-in client:

* The configuration from the Enterprise Admin Console or a bootstrap server hasn't loaded yet at this launch.
* The app can't read its record of earlier connections.
* Windows won't start `ssh.exe`, or the program in `sshClientPath` gives no answer.

Mei can search `ssh.log` for `this connection attempt uses` to see the reason.